A customer told Gareth that two outage reports from his company looked as if they came from different businesses. He oversees four support leads on rotating shifts, and each of them writes the customer document in a personal style, with different wording about credits.

One of the leads has already built a custom skill in Claude Cowork called `/incident-review`, saved from an earlier incident review task. The skill carries the team's template, its tone guide and its language for service-level agreement (SLA) credits. Gareth has that lead share the skill with teammates. Once it is shared, every incident gets the same customer document, no matter which support lead was on shift when it happened.